An owner who thinks a seasonal factor such as 1.9x is too high needs the chance to object before the purchase order is sent. Placing the unadjusted current velocity (the 28-day rate, say 0.4/day) beside the adjusted sizing rate (0.76/day) provides that chance. Each adjusted line also gives the factor's basis, the units on hand with days of cover at the seasonal rate, and a status such as ORDER NOW. This report format is set by inventory-planner, a skill in Anthropic's Small Business plugin.